**Do files and repos come back in separate lists?**

*I figured a session's uploaded files and its GitHub repos would be under different keys. How do I tell them apart?*

They share one array. The example response for List Session Resources, the beta Claude API endpoint `GET /v1/sessions/{session_id}/resources` for Managed Agents, shows a `file` resource and a `github_repository` resource side by side in `data`. Read each item's `type` field to distinguish them.

Both sample items have these fields in common:

- `id`, which begins with `sesrsc_` (for instance `sesrsc_011CZkZBJq5dWxk9fVLNcPht`)
- `type`
- `mount_path`
- `created_at` and `updated_at` timestamps

Beyond those, the file item adds `file_id`, while the repository item adds `url` and `checkout`.